**My CI job uploads a plugin fine but can't fetch it afterward to confirm. The key has `write:plugins`. Doesn't write access include read?**

It doesn't. On the Claude Enterprise Plugins API, `write:plugins` covers the `POST` and `DELETE` endpoints and grants no reads. Your upload with `POST /v1/organizations/plugins` is permitted, while the follow-up `GET /v1/organizations/plugins/{plugin_id}` is outside what that scope allows.

You don't need a second key to fix this, since one Enterprise Admin API key can carry several scopes. For an integration that uploads a plugin and then reads it back, use a key with both `read:plugins` and `write:plugins`. Your organization's primary owner creates these keys on the API settings page in claude.ai, found as **API** under **Organization settings**.